An interior design startup is writing an internal page that lists, for each part of its stack, what the vendor keeps. The developer reaches the folders of instructions and scripts that help Claude build mood-board slide decks, and is unsure whether they vanish after each request.

Those folders are Agent Skills, which run through the code execution tool on the Claude API. The feature is not covered by zero data retention (ZDR) arrangements. Two kinds of data are retained under Anthropic's standard data retention policy: Skill definitions and execution data.

The accurate entry for the page is therefore "Agent Skills: not eligible for ZDR; definitions and execution data kept under the standard policy." An organization's ZDR arrangement does not change that entry, since Skills fall outside such arrangements.